**`--content` on `ant beta:memory-stores:memories`**

`--content` is a plain scalar flag on the `beta:memory-stores:memories` resource of Anthropic's `ant` CLI, which works with Managed Agents memory stores. It does not resolve `@path` file references. A value like `@./notes.txt` is sent exactly as written, not replaced by what the file holds. To load a file into that field, set the field in a stdin body, where a quoted string starting with `@` is replaced by the named file's contents.